Each session in Claude Managed Agents corresponds to one run of the agent. For every session, Anthropic provisions a separate sandboxed container, and the agent's tools, such as `bash`, `read` and `write` from the prebuilt toolset, execute inside it. One exception applies: when the environment is `self_hosted`, the tools execute on the developer's own worker rather than in a container that Anthropic provisions.